A cloud engineer runs Claude Code against Amazon Bedrock and supplies AWS credentials through `awsCredentialExport`. The credentials his company issues have lifetimes that aren't one hour, and he wants to know how long Claude Code holds on to them before getting new ones.

The answer depends on the version. Before Claude Code 2.1.176, credentials from `awsCredentialExport` were cached for a fixed 1 hour. Claude Code 2.1.176 (June 12, 2026) improved Bedrock credential caching so that they were cached until their `Expiration` instead.

On 2.1.176 or newer, then, the cache follows the `Expiration` that comes with the exported credentials, not a one-hour timer. If he is seeing hourly behavior that doesn't match his credentials' lifetime, he should run `claude --version` and check whether his installation predates that release.